Access tokens for the Claude API offer no way around the restrictions on `limited` cloud sandboxes in Claude Managed Agents (beta): they fail in the same cases as API keys. Other Claude credentials that come from another organization fail on every documented restricted call. That documented list is not exhaustive, since it does not include every call that the API rejects. Before December 14, 2026 only the errors marked "already fails" apply, and the rest follow in stages.